Priyanka, a data engineer at an insurance firm on a Claude Enterprise plan, is asked to build a fresh dashboard of token consumption. A colleague's older job already pulls similar numbers from `GET /v1/organizations/analytics/usage_report` with a `read:analytics` API key, and copying that call looks like the quickest route.

That endpoint is the wrong base for new work. It belongs to the legacy Claude Enterprise usage and cost reports, and new integrations should use `GET /v1/organizations/analytics/usage` in the Usage and Cost Analytics API instead. Priyanka builds her dashboard on the newer endpoint.

Her colleague's job is a different case, because it is an existing integration. To move it off the legacy report, he follows the guide titled "Migrate from the Claude Enterprise usage and cost reports".